Claude in Claude.ai can turn the data in a task tracker into a one-page status report for leadership, which serves as an executive summary. After Claude has built the tracker, a follow-up prompt can specify the contents:

```
Using the task tracker data, create a one-page status report for leadership. Include: overall progress percentage, number of blockers, which workstreams are at risk, and top 3 items that need executive attention.
```